An analyst has a long industry report in PDF form and ten minutes before a call. She wants only the main points, and she asks a colleague whether she should use the team's Claude plugin for PDFs.

For this job the answer is no. The PDF Viewer plugin, in Anthropic's anthropics/knowledge-work-plugins repository, is meant for interactive, visual workflows, where someone wants to see a document, mark it up and download an annotated copy. Its README advises against using it just to summarize or extract text from a PDF. The reason given is that Claude can read PDF files natively, which is faster for pure ingestion.

She should simply have Claude read and summarize the report. If she later wants to highlight passages and keep a marked-up version, the plugin and its `/pdf-viewer:annotate` command suit that task.